A support engineer's script builds a question from a ticket's description field and passes it to Claude Code. On one ticket the customer had typed only a few spaces and a line break, and the run ended with an error and no answer.

Claude Code rejects input that consists only of whitespace, meaning spaces, tabs or line breaks with no visible characters. It says so in one of two wordings:

- `Error: Input contained only whitespace`
- `Blank prompt — the message was only whitespace, so nothing was sent to the model.`

The second wording states outright that the model never received the message. The cause lies in the input itself, so sending the same blank text again won't help. The engineer adds a check to his script that skips tickets with blank descriptions, so that Claude Code is called only when there is real text to send.